**Code review: a Python cost summary that finds no projects**

A developer is summarizing a beta report by project and project tag from the Usage and Cost Analytics API on Claude Platform (beta header `analytics-usage-cost-2026-08-24`). The variable `rows` holds the rows already fetched through the Python SDK.

```python
kept = [
    row for row in rows
    if row.claude_project_id is not None and row.tags is not None
]
```

The pull request says that `kept` comes back empty.

**Comment 1: look at the request first.** `claude_project_id` is `None` on every row unless the request groups by it, and `tags` is `None` on every row unless the request groups by a tag. An empty `kept` is the expected outcome of a request missing either grouping.

**Comment 2: check the tag spelling downstream.** If the grouping is there and later code still finds no tag value on any row, it may be looking the value up under a different spelling. Rows show the tag key as it's stored, so read it that way.

**Comment 3: this filter drops real spend.** Even with correct grouping, some rows have no project ID and therefore no tag value. They are expected. They include usage outside a project, even if its chat or session is tagged, usage from products that record no project, most usage from before the organization had reporting by project, and some usage that had no project assigned at the time though its session has one.

**Comment 4: reconcile.** Compare the sum with a total from the same request minus its group-by values. Adding the rows with no project or no tag value is the first check when the numbers differ by more than rounding.